A nonprofit that wants to fund its mission, change the way it runs, or create new tools and services for its community is the audience Anthropic has in mind for one of its offerings. According to Anthropic, nonprofits collaborated on its design, and it is meant to turn limited resources into lasting impact. That offering is called Claude for Nonprofits.